`LD_LIBRARY_PATH` is the environment variable that the Zoom plugin's Video SDK Linux session-join example extends just before starting its bot. From the `bin` directory, the example appends `../lib/zoom_video_sdk`, the SDK library directory, to that path. It then launches `ZoomVideoSDKBot` with three arguments in order: a session name, a user name and a JWT token. The Zoom plugin is partner-built and lives in Anthropic's knowledge-work-plugins repository.

```bash
export LD_LIBRARY_PATH=$LD_LIBRARY_PATH:../lib/zoom_video_sdk
./ZoomVideoSDKBot "test-session" "Linux Bot" "$JWT_TOKEN"
```